**Q: I'm building a bot on the Zoom Video SDK for Linux and would like each speaker's audio separately, not only one blended track. Is that available?**

Both forms are available, and both come through the main `IZoomVideoSDKDelegate` interface that you register with `addListener`. The Video SDK Linux guide in the Zoom plugin for Claude shows two raw audio callbacks. `onMixedAudioRawDataReceived` delivers mixed audio as an `AudioRawData*`. `onOneWayAudioRawDataReceived` delivers per-user audio, passing both the `AudioRawData*` and an `IZoomVideoSDKUser*` for the user.

```cpp
virtual void onMixedAudioRawDataReceived(AudioRawData* data_) override { /* Mixed audio data */ }
virtual void onOneWayAudioRawDataReceived(AudioRawData* data_, IZoomVideoSDKUser* pUser) override { /* Per-user audio */ }
```

For separate speakers, implement the one-way callback and use `pUser` to tell the streams apart.